**`System.Xml.XmlDocument` error in a PowerShell install of Claude Code**

```text
System.Xml.XmlDocument : The term 'System.Xml.XmlDocument' is not recognized as the name of a cmdlet, function, script
file, or operable program.
```

This error tells you that the Claude Code install URL sent back something other than the install script. `irm` was able to parse the response as XML, so it returned an XML object instead of text, and `iex` then tried to run that object's type name as a command. Match on the type name itself, which stays constant while the surrounding wording differs by PowerShell version and system language.